**Building lists of companies and people from Claude**

To keep a list of companies from within Claude, a user has `create_company_list` to make it, `add_companies_to_list` to add companies and `get_company_list_entries` to get its entries. Lists of people follow the same pattern with `create_people_list`, `add_people_to_list` and `get_people_list_entries`. These six list tools are part of Harmonic, a listing in the Claude marketplace on claude.com.